A genealogy service inherited an archive of Claude Fable 5.2 research conversations, some created under its own account and some under a former vendor's. The developer suspects that the saved reasoning isn't always reaching the model, and she has been comparing answers by eye to guess when.

A beta header reports it directly. Thinking blocks from Claude Fable 5.2 and Claude Mythos 5.2 work only in the producing account or an account linked to it. Blocks sent from another account are dropped before the model receives them, and the request still succeeds. To see those drops, she sends this beta header:

```text
thinking-binding-controls-2026-08-01
```

The response then lists each dropped block in `input_transformations`, marked with:

```text
reason: "organization_binding_mismatch"
```

This reporting applies on the Claude API and on Claude Models on Google Cloud (Google managed).